**Q: I've never written a grading rubric. What should one look like for a commerce-evals case?**

In the commerce-evals skill of the commerce-builder plugin (anthropics/commerce-agents), a rubric is the part of a case that goes to a judge model, and it follows one template:

```json
"rubric": "PASS if <condition>. FAIL if <condition>."
```

It has one PASS condition and one FAIL condition, written so that no response satisfies both. It names the fixture fact that decides the result, such as the updated delivery date or the price today. Any variants you accept are written into it. It says nothing about tone, length, or the order in which components appear.